**Reading `error_description` on `unauthorized_client`**

`error_description` usually names the cause when a Linked billing refresh (Claude Platform OAuth, beta) gets `unauthorized_client` from `auth.claude.com`. Typical causes are a missing default workspace and `offline_access` no longer being on your app. Correct what it names and send the refresh again. One cause can't be cleared by resending: once the app's operator service account has been changed or archived, each refresh of a working token returns `unauthorized_client`, however often you repeat it.